**Q: A quick "just bumping this" follow-up can't hurt, right? Is that what outreach-composer sends when a prospect goes quiet?**

No, the skill treats that as a mistake. The gotchas file for outreach-composer, in Anthropic's Small Business plugin, says that "Just bumping this to the top of your inbox" tells the recipient the sender has nothing to add but wants attention anyway. By its account, such a message converts poorly and costs goodwill.

The rule is "Every touch earns its place or it does not go." A follow-up can earn its place by adding a relevant result that wasn't mentioned before, as in the file's good example:

```
Subject: Re: Kellogg Street
Hi Dana — one thing I should've mentioned. Corwin & Bay went from 9 separate
contracts to 1 last year, came out 14% cheaper. Same setup as yours.
Thanks, Ray
```